# Decision guide: should this cloud account be linked in the Verification Portal?

User profile IDs tell Anthropic which end customer a Claude request belongs to. On some cloud platforms, Anthropic also needs the cloud account linked to your Anthropic organization. Work through these questions for each AWS account or Google Cloud project.

**Does it send user profile IDs to Amazon Bedrock or to Claude Models on Google Cloud (Google managed)?** If so, it needs a link. Requests from an unlinked account or project can't be traced to your user profiles, and the programs granted to those profiles stay inactive on that traffic.

**Does it carry only your own usage?** It needs no link. Your own usage belongs in an account or project apart from the ones serving end customers.

**Which organization should it link to?** Only the one that creates your user profiles.

**Has Anthropic already given it access?** Speak with your Anthropic account team before going further. Linking can terminate existing access, a data retention exemption being one example, and you have no way to unlink on your own.

**Is it an AWS account for which you want Enterprise Frontier Safeguards or zero data retention (ZDR)?** Don't begin in the portal. Such a link always starts from AWS, and your account team can explain the method.

**Is it a project on Claude Models on Google Cloud (Google managed)?** Consider ZDR before linking. Once your company accepts ZDR terms, the link can extend ZDR to all end customers in that project.